**Reference sheet: the 15 tools of k-ID's neimo. plugin**

*What the plugin is.* k-ID offers neimo. as its research assistant for regulation concerning children's digital safety. It appears among the plugins in the Claude marketplace, and it can be added to Claude from there.

*What stands behind it.* The marketplace listing says that k-ID's legal team maintains a structured knowledge base, and that neimo.'s answers are grounded in that knowledge base instead of being generated from the model's memory.

*What it lists as tools.* The listing names 15 tools. It gives their names in alphabetical order without individual descriptions, so the grouping below follows only the form of each name.

Seven names begin with `lookup_`:

- `lookup_legal_horizons`
- `lookup_market_insights`
- `lookup_online_safety_resources`
- `lookup_recent_updates`
- `lookup_regulation`
- `lookup_regulation_events`
- `lookup_state_laws`

Two names begin with `search_`:

- `search_kb_semantic`
- `search_primary_sources`

Six names share a first word with no other tool:

- `compare_regulations`
- `discover_sections`
- `fetch_source_content`
- `get_metric_glossary`
- `market_profile`
- `submit_feedback`

The three groups of seven, two and six add up to the 15 tools on the neimo. listing. Two names in the first group are easy to confuse: `lookup_regulation` and `lookup_regulation_events` are separate tools. A third tool, `compare_regulations`, uses the plural form of the word, while both of the lookup tools use the singular.